`exclude_tools` refers to a tool by its `name`, not by its versioned `type`. The option belongs to `clear_tool_uses_20250919`, tool result clearing in the Claude API's context editing beta (header `context-management-2025-06-27`). These Python SDK arguments define two tools and keep web search from being cleared:

```python
tools=[
    {"type": "text_editor_20250728", "name": "str_replace_based_edit_tool"},
    {"type": "web_search_20250305", "name": "web_search"},
],
context_management={
    "edits": [
        {"type": "clear_tool_uses_20250919", "exclude_tools": ["web_search"]}
    ]
},
```

The list entry is `web_search`, the name, and not `web_search_20250305`.